"My server only ever talks to one local client over standard input and output, so why can't it just remember the earlier setup?" asks a hobbyist building a notes tool on the Model Context Protocol (MCP).

SEP-2575, "Make MCP Stateless" (created 2025-06-18, status Final), applies the stateless design to the STDIO transport as well as to HTTP. Stateless here means that each request is understood in isolation, without session state that the receiver retained from previous requests. The reasoning is that the transport should be an implementation detail only. If one version of a protocol supports functionality that doesn't map cleanly to another version, the two are really different protocols. The hobbyist should therefore follow the same stateless-by-default model on STDIO as on HTTP, and check the current MCP specification for the authoritative rules.